Section 4.4 of the NIH/FDA protocol template in the clinical-trial-protocol skill (anthropics/healthcare repository) offers example text, meant to be customized, that treats two milestones separately. An individual participant has completed the study after finishing all of its phases, including the last visit or the last scheduled procedure shown in the Schedule of Activities (SoA) in Section 1.3. The end of the study itself is defined as completion of the last SoA visit or procedure in the trial globally.